**How the daily-production-report skill decides whether to trust its data**

The daily-production-report skill belongs to Claude for Manufacturing, a reference plugin in Anthropic's claude-plugins-official repository, and it produces a plant's morning production report. Step 1 of its workflow confirms that the data is fresh. Claude is told to check the data quality report from `data-consolidate`, the skill that builds the plant's consolidated dataset, along with the `as_of` value on each row. When last night's export did not land, the report says so at the top, directly under any safety block. Nothing about data age may sit above a safety-flagged record, not even a one-line note.

The skill's reasoning is that a report built on stale data is worse than no report, "because it gets believed and acted on." Yesterday's data is therefore never silently reused. A data source whose timestamps run later than the present is flagged `future_timestamp`; the report says its dates can't be trusted and gives it no age.

Two kinds of input feed the report. The consolidated dataset is primary and carries the freshness picture and the classified key mismatches. The plan, output and downtime exports supply rows at their native grain. If the dataset and an export disagree on a count, Claude is to report both and name which is which, because the skill treats a discrepancy as a finding about the export and not as a number to choose between.

Individual downtime rows get similar scrutiny. A row flagged `end_before_start` ends before it begins, and one flagged `duration_mismatch` states a duration that disagrees with its own start and end. Such a row still counts as an event, but its minutes stay out of every total and out of the minutes ranking. The exclusion is stated beside the ranking, and no figure is picked for the row.